A regional sales director's team works partly at desks and partly on the road from phones. They have already built up projects in Claude, and before asking for the new parallel-work feature she has two worries: whether field staff can use it away from a computer, and whether the projects they already have will disappear.

Anthropic's November 30, 2026 changelog entry on the new Projects beta, where Claude runs related work as parallel threads on Team and Enterprise plans, addresses both. Projects works on web, desktop, and mobile, and existing projects stay. One condition applies: that availability is for eligible organizations. To find out whether her company qualifies and how to get set up, she or her administrator should read the admin Help Center article, which covers eligibility and setup.